**Q: We run Claude Desktop on 3P and have built a catalog of internal plugins. Where do I register it so that our staff's desktops pick it up?**

Register it wherever you already manage your Claude Desktop configuration. The catalog is a plugin marketplace, a `marketplace.json` file that lists Claude plugins, and there are three places to add one. If you deliver settings by MDM or a bootstrap server, add an entry to `allowedPluginMarketplaces`. If you use the Enterprise Admin Console, add it on the **Plugins** page under **Desktop 3P** in **Organization settings**. If you use the in-app configuration window, go to **Plugins** and click **Add marketplace**. Claude Desktop then keeps each device in sync with the marketplace, in both the Claude and Code tabs.